**Why did a corrected message break my Claude Opus 5.6 chat?**

A chat tool lets a user fix a typo in a question asked several turns ago, then resends the conversation to `claude-opus-5-6` together with the thinking blocks from the model's prior replies. That request can be rejected with a 400 error, because altering past turns while passing thinking blocks back is a known trigger on Claude Opus 5.6. The explanation is in Claude Platform's guide named "Preserved thinking," at https://platform.claude.com/docs/en/build-with-claude/preserved-thinking.